**Q: Odd behavior here. My Claude API requests to Claude Opus 5 never mention thinking, yet the model is clearly reasoning first. Did something get enabled on our account?**

That is the model's default. Thinking is on out of the box for Claude Opus 5, so a request with no `thinking` parameter runs with adaptive thinking, the mode named by `thinking: {type: "adaptive"}`. An absent parameter does not mean "off" on this model.

To stop it, say so explicitly and keep effort at `high` or below:

```json
{
  "thinking": {"type": "disabled"},
  "output_config": {"effort": "high"}
}
```

Claude Opus 5 accepts that pair, but it returns a 400 if `disabled` is combined with effort `xhigh` or `max`.